An internal cost sheet saying that only the feature path ran may come from a plant without Fusion Manufacturing, since toolpath timing depends on that workspace being connected. Two more things are needed as well: cutting data, from the Plant context or a named Fusion tool library, and a confirmed geometry estimate carrying a `document_ref`. Before any connector call, the instruction is to read `design-space-explore/reference/cad-adapter.md` for the calls and what breaks them. Those are the entry conditions for the CAM path of the quote-build skill in Claude for Manufacturing.